Claude for Teachers is described by Anthropic as part of its broader efforts in education, which focus on supporting teachers and improving learning outcomes for students. Anthropic also said on August 28, 2026 that, through its Beneficial Deployments mission, it continues to publish teaching skills as public goods for the community of developers building for teachers.